Alphabetical order applies in two places when a custom detekt rule is added for the Anthropic SDK for Java. One is the rule's default configuration, an `active: true` entry in `src/main/resources/config/config.yml`. The other is the rule's registration. Within the `anthropic-java-detekt-rules` module of anthropics/anthropic-sdk-java, that registration is made in the file `AnthropicRuleSetProvider.kt`.